A cache diagnostics fingerprint is the record that the Claude Messages API keeps so a later request can be compared for prompt cache misses. The API stores one only for requests that include the `diagnostics` object. Its contents are limited to cryptographic hashes and token-count estimates. Each fingerprint is keyed by the response `id`, scoped to the organization and workspace, set to expire after a short period, and used for no other purpose.